A volunteer who maintains a Model Context Protocol (MCP) SDK receives a large pull request adding an optional protocol feature, along with a comment claiming the SDK is non-conformant without it. SEP-2133, the MCP extensions proposal created 2025-01-21 that reached Final status, lets her decline. SDK maintainers have full autonomy over extension support and are under no obligation to implement any extension or to accept a contributed implementation. The conformance claim is also wrong, because extension support is not required for 100% protocol conformance, nor for the SDK conformance tiers that were upcoming when the SEP was written. Accepting has a cost she should weigh: maintainers are solely responsible for implementing and maintaining any extension they choose to support. For changes since finalization, the current specification is the authority.